Before a renewal meeting, an operations manager named Hana wants to know whether the seats her company pays for are being used, and whether anyone has picked up the design tool. She is an Owner on a Claude Team plan.

The Overview page of usage analytics, offered on Team and Enterprise plans, answers both questions. Hana clicks her initials in the lower left corner and selects Analytics. The Summary gives three headline figures: weekly active members, PRs (pull requests) created in Code, and sessions in Cowork. The "Who's using Claude?" section shows active members and assigned seats, groups, and members. To narrow the picture, she uses the dropdown on the Active members and assigned seats chart, which filters by product. Claude Design is one of the choices in that dropdown, so she can select it directly.